A developer runs a chemistry tutoring app. Now and then Claude declines a question, so she wrapped every call in a catch-all loop that resends the request to another model. The loop also fires on ordinary errors, which hides real bugs.

The client-side refusal fallback middleware, a beta feature of the Claude SDKs, replaces that loop. She gives it a fallback list, and when a Create a Message response comes back with `stop_reason: "refusal"`, the middleware retries the request with the list's entries in order. The category of the refusal doesn't matter, because every category qualifies for a retry.

A refusal is the only trigger. If the first request fails with an error, that error reaches her code as usual and no fallback model is tried, so her existing error handling keeps seeing real failures.